**Using a server without installing its code**

Suppose a server touches none of your files, needs no local tools, and never reaches your local network. In that case, skip the local install entirely and connect to its remote version. You gain three things: nothing executes on your computer, no token has to sit in a local configuration file because the protocol's own authorization flow is used, and fixes are applied once, centrally. For Model Context Protocol (MCP) servers, this remote option is delivered over Streamable HTTP. Security concerns then shift from the threat model of your machine to the protocol-level threat model.